Skills and connectors are two ways to extend Anthropic's Claude Science. Any pipeline can be saved as a reusable skill, and a lab's preferred tool can be linked with a connector. Every future session inherits the addition automatically. Claude Science also includes fully sourced indication dossiers, which Anthropic describes as available today, and a growing set of skills that build the case behind every program.